Halfway through a streamed answer, a mobile team's Rust backend receives a failure notice inside the stream itself. The on-call engineer wants to classify it and goes looking for a status to branch on.

In the Anthropic Rust SDK (anthropics/anthropic-sdk-rust), an error event in a stream is an `ErrorEvent`. It has no `status()`, so there is no status for her to read from it. It does have `kind()`, which follows the event's code or type, and that is the method she uses to classify the failure.

The repository's CLAUDE.md presents this as a rule of its own. It says the arrangement "takes the place of the shared rule that such an event never gets the class for a status." For this SDK's hand-written code, the `ErrorEvent` rule is the one that applies.